Only one of the two eligibility statements for direct prompting of Claude through the Messages API carries a parenthetical caveat and a description. The caveat says that restrictions apply to Covered Models, and the description limits the subject to standard API calls for generating Claude responses. That qualified statement belongs to zero data retention. The other statement has neither a caveat nor a detail line and says just "Eligible"; that one is the HIPAA status.